If you want every Claude API model ID to carry over untouched on Google Cloud, note which offering leaves older IDs alone. Both offerings use Claude API IDs for Claude 4.6 and later models. For models earlier than Claude 4.6, an ID such as `claude-haiku-4-5-20251001` stays the same on Claude Models on Google Cloud (Anthropic managed), whereas the Google managed offering puts `@` before the snapshot date.